Your organization's secrets manager is the channel for delivering MCP tunnel tokens in Claude Enterprise. After creating the connect token, and a setup token where the engineer needs one, the Owner passes them along that way. The engineer also needs the tunnel's ID, which starts with `tnl_`, and its domain, and the Owner provides both as the last step of creating the tunnel and its tokens.